To update a playlist's published rooms, add a digital signage image or video, update an image or video file, or delete a Digital Signage content item for a Zoom sub account, the classic OAuth scope in the Rooms Web category is `room:write:master`. Merely listing the rooms where a Digital Signage library playlist is published is the sole API attached to its read counterpart. The Zoom plugin's classic scopes reference names that counterpart `room:read:master` and describes it as "View sub account's Zoom Rooms information".